"Summarise my last team meeting." "Find Vidcast videos about the new product onboarding." "What meetings do I have this week?" "Find all my unread messages for today". These everyday sentences are sample prompts a user can put to Claude to reach Webex meetings, messages and Vidcast videos. They appear on the Webex for Claude listing in the Claude marketplace, which presents the Webex Suite MCP.